The Clinical Trial Initialization Skill in Anthropic's anthropics/healthcare repository gives sample clarifying questions for a drug with an unclear phase, using "cancer immunotherapy" as the example. They ask what phase trial is planned (Phase 1/2/3), whether it is first-in-human or prior safety data exist, and what the target cancer type and line of therapy are. For an unclear comparator, meaning what the intervention is compared against, the samples ask whether it is placebo, standard of care or active control, and whether existing treatments should be considered as comparators.